On a developer's own machine, pasting a Claude API key into a Python script is the habit to avoid. The Anthropic Python SDK can find credentials in the environment, so the preferred constructor call is the empty one:

```python
import anthropic

client = anthropic.Anthropic()
```

An explicit form exists too, `anthropic.Anthropic(api_key="your-api-key")`, but it is meant only for situations where the program has to supply one specific key.